In Claude Managed Agents, the advisor feature (a model that a session consults mid-turn) comes with two details worth knowing. First, it has its own consultation threads. Second, what the advisor delivers takes one of two forms, plaintext or redacted, so a developer cannot count on every delivery being plaintext. The feature is configured in the agent's `multiagent` setting:

```
advisor: {type: "enabled", model}
```